OpusClip's decision to adopt Claude Code on its revenue team was tipped by one call transcript, according to Anthropic's case study. After the team began feeding transcripts in, Claude Code surfaced a conversation with a customer who had tried to upgrade their plan six times in two weeks and kept being routed incorrectly by OpusClip's support chatbot. The customer signed a $20K annual plan that same day. Once the routing issue was fixed, the channel generated more than $200K in additional pipeline.